# Audit checklist: automatic plugin updates in Code sessions of Claude Desktop on 3P

Work through these checks to learn which plugins Claude Code can update without asking in Claude Desktop on third-party (3P) 7.37095.0 or later.

**1. Sort the marketplaces by default.** Most of Anthropic's marketplaces and Anthropic's list of plugins have auto-update on. From Claude Desktop 20.24353.0, so do marketplaces added in Claude Code's managed settings, except those whose `ref` is a full commit SHA. Other marketplaces have it off.

**2. Look for changes to the default.** Auto-update for a marketplace can be turned on by a user, by Claude Code's managed settings, or by the settings of a repository that the user trusts. To turn it off for one marketplace in managed settings, put `"autoUpdate": false` in that marketplace's entry.

**3. Set aside sessions without updates.** Claude Code updates nothing in tasks, in Chat conversations, or in any Code session when `inferenceGatewayAuthScheme` is `x-api-key`. The same holds for Code sessions on an SSH host or in WSL before 20.3155.0 (before 19.39161.0 with the Enterprise Admin Console), and for Code sessions started by your organization's launcher when it passes on the environment variables that it receives. Check for `FORCE_AUTOUPDATE_PLUGINS`, which enables updates in these Code sessions too.

**4. List the hosts.** Expect requests to each marketplace's own host with the user's Git credentials, and to any other host that a marketplace names for plugin files. Anthropic's official marketplace comes from `downloads.claude.ai`, or from GitHub if that fails, and Anthropic's list of plugins comes from `api.anthropic.com`.

**5. Don't count `allowedEgressHosts` as a control here.** Claude Code sends these requests from outside the sandbox, so that key doesn't limit them.